The `pairing` policy of the Claude Code iMessage plugin answers a sender who is not on the allowlist with a pairing code. It carries a warning in the plugin's ACCESS.md: every contact who texts the Mac will receive a code, so it should be used only if very few people have the number. A pending code is either approved or discarded with a skill command, shown here with the example code `a4f91c`:

```
/imessage:access pair a4f91c
/imessage:access deny a4f91c
```